Progress updates are the narration that Claude Fable 5.2 writes between tool calls. The Messages API delivers them as `thinking` blocks, with one at most ahead of each tool call. Claude Opus 5 delivers the same kind of narration as `text` blocks. To keep displaying it after a move to `claude-fable-5-2`, set `thinking.display` to `"updates"` (beta) or `"summarized"`, then render the `thinking` blocks that have content and sit between `tool_use` blocks.